**Reading the code: a minimal fallback credit retry in Python, argument by argument**

The listing below uses Anthropic's Python SDK to retry a refusal from `claude-opus-5-5` on `claude-opus-4-8` with fallback credit, a beta Messages API feature that discounts such retries.

```python
import anthropic

client = anthropic.Anthropic()
messages = [{"role": "user", "content": "How do I prevent buffer overflows in C?"}]


def send(model, messages, token=None):
    return client.beta.messages.create(
        model=model,
        max_tokens=1024,
        cache_control={"type": "ephemeral"},
        messages=messages,
        fallback_credit_token=token or anthropic.omit,
        betas=["fallback-credit-2026-07-01"],
    )


response = send("claude-opus-5-5", messages)
details = response.stop_details
if details and details.type == "refusal":
    token = details.fallback_credit_token
    response = send("claude-opus-4-8", messages, token)
print(response.model)
```

`cache_control={"type": "ephemeral"}` matters because the discount concerns prompt caching. Every model keeps a separate cache, so a switch of model means writing the conversation into a new one, and a write is more expensive than a read. With the token, whatever the first model read from its cache is charged at the read price on the retry. The refusal itself and the retry's remaining tokens keep their normal prices.

`betas` sits inside `send`, so both calls carry it. That is required: `fallback-credit-2026-07-01` has to accompany the first request as well as the retry.

`token or anthropic.omit` leaves the parameter out when there is no token, as on the first call, and fills it in when there is one.

The `if` line checks that `stop_details` exists before it compares `type` with `"refusal"`. Only then does the code read `details.fallback_credit_token`.

The second `send` reuses the same `messages` and changes the model. Redemption requires the same request, a permitted fallback model, and a delay of no more than 5 minutes, so a job queue that holds the retry longer than that misses the window.